After any update to Claude or to its endpoint detection and response (EDR) software, an organization running that software in the Claude Cowork virtual machine has to test it again, just as it must before first deploying it. If testing is skipped, Anthropic bears no responsibility for the claims that result. The organization answers for the software and, as its agreement with Anthropic describes, for claims arising from it. These duties come from the terms of the Cowork EDR integration on Claude Desktop (beta, Team and Enterprise plans).